**Storage folder setting**

**Storage folder**, in **Settings > Desktop app** of Claude Desktop on third-party (3P), shows the path to use when looking for a project's folder on the device. By default, the project's folder is in the **Projects** folder at that path. Versions before Claude Desktop 19.9903.0 show the path in a different place: under **Cowork files** in **Settings > Cowork**. A user reads it on the old device when copying a merged project's folder to a new device.